Each time someone signs up for her firm's client forum, a field marketer labels the person by hand: which company, how senior, what they can't eat, whether they come from a major customer. She wants to stop repeating the routine.

Automating manual actions is one of the uses given for the RSVPify connector, which lets Claude work in the RSVPify event operations platform. The example prompt on its Claude marketplace listing reads: "For every new registrant, tag them by company from their email domain, tag anyone whose title contains CEO, CFO, or Founder as C-Suite, tag dietary restrictions from the intake question, and flag anyone from our top 20 accounts as VIP."

Each of the four rules states where its information comes from: the email domain, the job title, the intake question or the list of top accounts. She can write her own rules in that form.